Four values are ready in a method of a wine-cellar cataloguing backend: which stored assistant to use, where it should run, a yes for asynchronous tools, and the label "Vintage import fix". The Java developer needs to know which builder method takes each.

Starting a Claude Managed Agents session goes through `SessionCreateParams`. Its builder has `.agent(...)` for the agent reference, `.environmentId(...)` for the ID of an environment created earlier, `.asyncTools(...)` for async tools and `.title(...)` for the session title. The finished params are handed to `client.beta().sessions().create(...)`:

```java
var session = client.beta().sessions().create(SessionCreateParams.builder()
    .agent(agent.id())
    .environmentId(environment.id())
    .asyncTools(BetaManagedAgentsSessionAsyncToolsEnabledParams.builder().build())
    .title("Vintage import fix")
    .build());
```

The agent has to exist already. `.agent(...)` also accepts the typed `BetaManagedAgentsAgentParams`, which carries both an ID and a version.